**Who decides whether idle time counts against availability**

Some machine idle time has nothing to do with maintenance: there was simply nothing to run, which is a common situation. A plant may or may not leave this no-demand time out of planned production time, the figure that run time is divided by to get availability. The choice belongs to the plant and is recorded during onboarding. In Anthropic's Claude for Manufacturing plugin, the `daily-production-report` skill's OEE reference instructs Claude, "Do not decide it here."